A property-management firm has tested its maintenance-ticket agent through a port-forward. Now its web backend, hosted outside the cluster, needs to call the agent server, and a developer suggests exposing the port as it is.

That would send a key across the network unencrypted. The self-hosted Claude Managed Agents server speaks plain HTTP on port 8400, and requests from your applications carry the server API key. Before clients outside the Kubernetes cluster connect, place a load balancer or ingress that terminates TLS in front of the `cma-server` Service.

After it's configured, verify the route from outside the cluster, substituting your hostname:

```bash
curl -s https://<host>/cma-server/healthz
```

A working setup responds with:

```json
{"status":"ok"}
```